**What saving in Connectors does to Microsoft 365 write tools**

Saving the Microsoft 365 write tool settings in Claude's Connectors takes effect at once, according to Anthropic's changelog for Team and Enterprise accounts. Tools left unblocked turn on when the settings are saved. In addition, "Always allow" choices that members made earlier can take effect. Because that setting lets Claude use a tool without asking anyone first, Claude may stop asking before it uses those tools.